**Check Performance in Excel**

Check Performance is an Excel tool under Review that removes formatting from empty cells, which makes a workbook lighter for Claude for M365 to work in. Save a copy of the workbook before running it. The tool strips formatting from any cell that looks empty, and that includes cells used for pixel art, so formatting you meant to keep can be removed along with the excess.